**Q: I take it a Claude for Manufacturing page won't just leave a heading blank when it has no data for that part. Is that so?**

That's right. Command-center pages in Claude for Manufacturing follow a rule called "absent is not zero," set out in `absent-is-not-zero.md`. When a part of the page has no data, the page says so. The rule separates three situations that could otherwise look alike. The statement "no open corrective actions in this window" is different from an empty heading, and both are different again from "we could not read the quality library."